**Keeping Claude going without a config file**

A graduate student is using Claude Code to clean up analysis scripts before a thesis deadline. Claude finishes a round of fixes and stops, and he types "keep going until they all run" over and over. A labmate suggested writing a hook, but he has no wish to edit configuration for one afternoon's work.

The `/goal` command in Claude Code fits this case. It is a built-in shortcut for a session-scoped, prompt-based Stop hook. A Stop hook runs when the main agent has finished responding and can make Claude continue. Prompt-based means the hook is an LLM prompt rather than a shell script. Session-scoped means it belongs to the current session.

He uses `/goal` in the session, and Claude keeps working toward his condition with no hook configuration written by hand.